**Authorization server problems that block Claude-issued auth**

Under Claude-issued auth for enterprise managed authorization (auto-connect), Claude can refuse an identity assertion because of the MCP server's authorization server. If none is confirmed, as can happen after a server URL change, the code is "audience_not_pinned". An issuer identifier that differs from the confirmed one gives "audience_changed". One that Claude does not issue assertions for, such as anything other than a plain https URL on a public host name, gives "audience_invalid", and one on an Anthropic-controlled host gives "audience_anthropic_host". The Claude Compliance API (`GET /v1/compliance/activities`) places these in `error_subtype` on `mcp_server_managed_auth_token_exchanged`.